Radek looks after the workstations at a small architecture firm with Macs, Windows PCs and a few Linux machines. He switched off self-updating for the Claude app everywhere, yet the Linux machines keep moving to newer versions.

Claude Desktop updates by a different route on each platform. On macOS and Windows, the app by default downloads updates automatically from Anthropic's update server, and setting `disableAutoUpdates` to `true` stops that. On Linux, new versions of the standard Claude Desktop package arrive through apt, the system's package manager, whatever the value of `disableAutoUpdates`. The key therefore explains why Radek's Macs and PCs held still, and it has no power over the Linux updates. To stop new versions from reaching those machines, he turns off Anthropic's apt repository on them, and his team then distributes each new version itself.